**Q: Which user actions send `access_denied` back to my redirect in Linked billing? Writing test cases.**

Two paths through the approval page are worth scripting. First, the person clicks **Cancel**: no connection gets created, and your app receives `access_denied` once the browser comes back. Second, the person has no organization that they can link, because they lack the Admin or Billing role in any Claude organization eligible to link. The page has nothing to offer them, and if they go back to your app, it receives the same error.

Those two cases don't exhaust the list. `access_denied` has other causes in Linked billing, so your tests shouldn't assume that it always maps to one of these. Linked billing belongs to Claude Platform OAuth, a beta whose behavior can change.